A developer-tools analyst, Ruben, tallies light versus full web searches made in Claude Code. Many rows in his spreadsheet have a blank type, and he has been filing them under light.

Those rows are in the wrong column. In a `PreToolUse` hook (a handler that Claude Code runs before a tool call), the `WebSearch` tool's `tool_input` can carry an optional `mode` string, which requires Claude Code v2.1.282 or later. The value `"standard"` requests a lighter search, and `"extended"` requests the full search. Some sessions don't send `mode` at all, and a call without it runs the full search. Ruben's Python hook should therefore count a missing value as a full search.

```python
import json, sys

tool_input = json.load(sys.stdin)["tool_input"]
kind = "light" if tool_input.get("mode") == "standard" else "full"
```